**Our wrapper for Claude Managed Agents always sends "please begin" as a `user.message` after defining the outcome. Is that needed? And is there ever a reason to pair the two events?**

Remove the "please begin" message. In Managed Agents (beta), the agent starts working the moment it receives `user.define_outcome`, the event holding the task description and grading rubric, so a kickoff `user.message` should not be sent as well.

One exception exists. An outcome worded in general terms, such as "fixes the reported bug", doesn't contain the material the agent needs, in this case the bug report. There you send both events in one `initial_events` array when creating the session, with the `user.message` carrying the report first and the `user.define_outcome` second.